**Requests for a long-approved customer suddenly started being refused in our EFS workspace. How could we have seen it coming?**

One possible cause is a withdrawn approval. Anthropic can withdraw a customer's approval for Enterprise Frontier Safeguards (EFS) and then refuse their requests in a workspace with EFS on. Regular checks catch such a change sooner than failed requests do. Run a scheduled job that retrieves each customer's user profile and reads `programs.efs`, which the C# and Go SDKs expose as `Programs.Efs`. If `programs.efs.status` is `rejected`, move that customer's traffic off EFS. Status change events, delivered by webhook on Claude Platform, let you check earlier, but they don't cover every change, so the scheduled job stays even after you subscribe.